Before filing any request, the CTO of a drone-surveying firm wants to know what could disqualify the company from Anthropic's added safeguards. Staff use Claude to write up flight logs, and the firm might later resell the tool to other surveyors.

Three limits apply to Enterprise Frontier Safeguards (EFS), which is in beta on Claude Platform. First, EFS is for the organization's internal use only, unless Anthropic approves the company to offer EFS to its customers, so the resale plan would need that approval. Second, an organization with HIPAA readiness turned on can't get EFS. Third, EFS can't be combined with some Anthropic access programs. The Cyber Verification Program is one that does combine with it.

For the third limit, the firm tells its Anthropic account team or Anthropic support which programs its organizations use. Beyond these limits, only eligible organizations qualify, and an unapproved one applies first.